A documentary producer's tool asks a single agent to locate archive footage, draft narration and compile credits. The developer would like to split those jobs among specialists, get a second opinion on hard calls, and halt one specialist that wanders off course.

Multiagent orchestration in Claude Managed Agents supports this arrangement. The agent of a session can hand work to other agents, either as subagents or in workflows, and it can consult an advisor model.

Oversight comes through session threads. Each agent in a multiagent session works in a thread, and you can perform four operations on threads: list, stream, interrupt and archive. The developer can list the threads to see who is working, stream the narration thread, interrupt the footage search when it drifts, and archive the credits thread afterward.